Which sources an answer cited can't be read from citation metadata in the transcript of a session on a user's machine, since the Claude Compliance API omits that metadata for the local sessions of Claude Enterprise organizations. The wording of the answer is still returned in its `text` block. For example, a reply based on web search results arrives without its source citations, and the block signals the omission by carrying `truncated` set to `true`.